Privacy mode in Claude's Personal Finance beta is enabled through settings on phones. On either iPhone or Android, the path is Personal Finance > Settings > Privacy mode. Once on, it hides the user's balances in Personal Finance, while chats are not hidden. The Claude changelog gave this mobile path on December 18, 2026, alongside a different menu path for the web and desktop.